# The `customize` skill in the Legal Builder Hub plugin

The Legal Builder Hub is a plugin in Anthropic's claude-for-legal GitHub repository that helps users discover, evaluate and install community legal skills. It builds a user profile during a first-run setup conversation called the cold-start interview. The `customize` skill exists for what comes afterwards: changing one thing in that profile without repeating the whole interview and without hand-editing YAML. Its command is `/legal-builder-hub:customize`, and it accepts an optional argument, which can be a section name or a description of the change the user wants.

The skill's description also lists the phrasings that should trigger it: "change my [thing]", "add a registry", "update my profile", "edit my config" and "customize".

Reading comes first. The skill instructs Claude to open two files:

```
~/.claude/plugins/config/claude-for-legal/legal-builder-hub/CLAUDE.md
~/.claude/plugins/config/claude-for-legal/company-profile.md
```

The first is the plugin's own config, and the second is the shared company profile one level up. When the plugin config does not exist, or still contains `[PLACEHOLDER]` values, the skill has Claude say: "You haven't run setup yet. Run `/legal-builder-hub:cold-start-interview` first — customize is for adjusting a profile you already have."

With a completed profile in place, the next instruction is to show a grouped map of it, giving a one-line summary of each current value. The map has eight sections:

1. Company / who you are
2. Your practice profile
3. Installed starter pack
4. Watched registries
5. Update preferences
6. QA strictness
7. Skill install defaults
8. Integrations

The user then picks a section or describes the change in their own words.